A backend engineer has one LLM plan subtasks and other LLMs carry them out. Her first version passed the plan around as free prose, and her code could not tell where one subtask ended and the next began.

The Claude Cookbook's orchestrator-workers recipe (Python, December 19, 2024) solves this with structured coordination. The orchestrator, the central LLM that plans the work, writes its subtask descriptions in XML, and helper functions parse the XML responses so that each worker LLM receives its own subtask type and description. XML-based communication is what makes the parsing reliable.

One caveat comes with it: XML parsing can fail when a model doesn't follow the requested format exactly. If she keeps seeing broken parses, the recipe's suggestion is to consider JSON as an alternative format for these messages.